Reusing data for a new purpose can contradict a privacy policy that limits the data to one stated use, if there is no fresh consent and no legitimate interest assessment behind the change. A policy can also be undercut when an activity produces a new category of data that the company's process for honoring user rights was never designed to handle. Anthropic's claude-for-legal repository counts both situations as privacy policy conflicts in the use-case-triage skill of its privacy-legal plugin.